While reading logs for a vinyl-record cataloguing app, a developer spots a stop reason her code has no branch for: `schema_enforcement_failed`. Her hand-written Python loop around Claude Opus 5.6 treated the turn like any other and went looking for tool calls to add catalogue entries.

On the Claude API, `stop_reason` tells why a response ended, and `schema_enforcement_failed` means the model's output never matched the schema. A manual tool loop should count that turn as a failure and execute none of its tools. The check goes early, right after handling `pause_turn` and before collecting `tool_use` blocks:

```python
if response.stop_reason == "schema_enforcement_failed":
    raise RuntimeError("output never matched the schema")

tool_uses = [b for b in response.content if b.type == "tool_use"]
```

`response` is the completed message from `stream.get_final_message()` in the Anthropic Python SDK.